**What details does Anthropic need to identify my S3 bucket?**

*I'm collecting information from our AWS team before registering customer-owned storage. What should I ask for?*

Ask for the owning account's ID, the bucket name and the region. When you register an External Storage (Anthropic's record of your bucket) through the Admin API for Enterprise Frontier Safeguards, which is in beta, these go in the `provider_config` object. For Amazon S3 it has four fields:

```json
{
  "type": "aws",
  "account_id": "111122223333",
  "bucket_name": "acme-claude-retention",
  "region": "us-east-1"
}
```

Set `type` to `aws`. The `account_id` value is the 12-digit ID of the AWS account that owns the bucket, while `bucket_name` and `region` name the bucket and its AWS region.